`computer_toolset_20260801` is what Claude Opus 5.6 requires for computer use on Amazon Bedrock. The earlier `computer_20251124` tool, which Claude Opus 5.5 and Claude Sonnet 5.5 accept on Amazon Bedrock, gets a 400 error from Claude Opus 5.6. Migrating has three parts: declare the toolset, drop the beta header of the earlier version, and update the agent loop. The toolset entry takes no `name` or display dimensions, as this Python line shows:

```python
tools = [{"type": "computer_toolset_20260801"}]
```